**How to draft Section 8.2, Safety and Other Assessments, under the clinical-trial-protocol skill**

The clinical-trial-protocol skill in Anthropic's life-sciences GitHub repository tells Claude what Section 8.2 of a clinical trial protocol should specify. These steps cover four of its components.

1. **Specify the laboratory tests.** Include a complete blood count (CBC) with differential, for which fasting is not required, and a comprehensive metabolic panel with creatinine clearance calculated by the Cockcroft-Gault equation. Add coagulation tests (PT/INR, aPTT) and urinalysis only if they are relevant, list disease-specific labs, and use local lab normal ranges as the reference ranges.

2. **Define the imaging.** State the modality, the anatomical coverage and acquisition parameters such as contrast versus non-contrast and slice thickness. Name the assessment criteria (RECIST v1.1, modified RECIST or WHO criteria), describe central imaging review if it applies, and specify storage in PACS in DICOM format.

3. **Schedule the physical examinations.** Place a complete examination of all body systems at the baseline visit and the final visit. At interim visits, use a directed examination that focuses on findings related to the intervention.

4. **Add heart monitoring where the study requires it.** If an electrocardiogram (ECG) is required, specify a 12-lead ECG, name the formula for the corrected QT interval (QTc), either Fridericia or Bazett, and define a threshold for QTc prolongation. The skill's example threshold is QTc >480 ms or an increase >60 ms from baseline. If cardiac assessments are required, specify an echocardiogram or MUGA scan that measures left ventricular ejection fraction (LVEF), and define the LVEF decline that leads to dose modification or discontinuation.